Model access settings in Claude Enterprise combine like other role permissions when a member belongs to several groups with different custom roles. Model access is additive: the member can use every model granted by any of the roles, provided the model is enabled at the organization level. Effort limits (caps on computation per response) take the highest value. For each model, the member receives the highest maximum effort level that any of their roles allows, and never more than the organization's cap for that model.